**How do we proceed if the Console won't accept connector submissions?**

*Q: Our Claude Console organization uses a customer-managed encryption key, so Console submission of connectors is off the table. What's the route for getting our connector reviewed for the Continue with Claude dialog box?*

Contact Anthropic support. That is the alternative for any Console organization whose data setting prevents submitting connectors in the Console, whether the setting is a customer-managed encryption key like yours, zero data retention, HIPAA readiness, or something similar. The feature you're asking about is sign-up from your connector, part of the Signing in with Claude beta. Its dialog box, which offers **Continue with Claude** to people who add your connector, stays off for your listing until you ask Anthropic to turn it on.